**Q: Once I've set a system prompt for Claude on Amazon Bedrock, am I locked into it for good, or can I swap it out?**

You can swap it between requests. The system prompt, which gives Claude its role, is set through the top-level `system` parameter on each `converse` call, so a later call can carry a different value:

```python
response = client.converse(
    modelId=model_id, 
    messages=messages, 
    system=[{"text": system_prompt}]
)
```

In this Python call, `client` is the Amazon Bedrock client, `model_id` identifies the Claude model and `messages` is the conversation. Give `system_prompt` new text before the next request and that request uses it. The limit is that the `system` value cannot change partway through a single `messages` list.